A product manager has three AI agents reviewing the same customer complaint at once. Two call it urgent, one calls it routine, and nobody on the team knows which answer to act on. Anthropic's article "Common workflow patterns for AI agents—and when to use them" (March 5, 2026) addresses this problem in parallel workflows, where several agents run simultaneously and their results are merged. Its advice is to design the aggregation strategy before implementing the parallel agents. The team should decide up front whether it will take the majority vote, average the confidence scores, or defer to the most specialized agent. Anthropic's reasoning is that a clear plan for synthesizing results keeps a team from collecting conflicting outputs with no way to resolve them. Had this team chosen majority vote beforehand, the complaint would simply be marked urgent.